Twenty-seven AWS regions, plus a choice of global or regional endpoints, made up the footprint that Anthropic reported on April 16, 2026 for self-serve use of Claude Haiku 4.5 and Claude Opus 4.7. The starting point for access was the Amazon Bedrock console, and every Bedrock customer was eligible from that day. The offering with this reach was Claude in Amazon Bedrock.